Claude Opus 4.7 marks the dividing line between two token-to-word ratios, because the current Claude tokenizer arrived with it. With the current tokenizer, 1M tokens corresponds to roughly 555k words, or about 2.5M Unicode characters. Models that came before Claude Opus 4.7 fit about 750k words in 1M tokens. All of these figures are approximations rather than exact conversions.